Before a budget vote, a school board member asks a simple question about a reading program under consideration: how much more do children actually improve when they use it, and who measured that?

For Amira, the AI reading tutor made by Amira Learning, Anthropic's customer case study gives two figures. Students reading with Amira experience 70% faster reading growth, and they gain a minimum of 7+ extra weeks of growth in one school year. The case study says that multiple independent research studies demonstrate that Amira drives far greater reading growth than other leading reading technologies. These results come as Anthropic's case study reports them, in an account of how Amira Learning uses the Claude Platform to power new features for reading comprehension and background knowledge.